**Q: I keep seeing "Claude Commerce Agents" mentioned. What is it, and who is it for?**

Claude Commerce Agents is the GitHub repository anthropics/commerce-agents, and it provides two commerce agents built on Claude that serve different people at the same business. The first is a shopping agent, which the business embeds in its app so that its customers can use it. The second is a merchant agent, which the business's own staff use to run the back office. One faces outward toward buyers, and the other faces inward toward the people who operate the store. In the repository, the code for the first lives under `shopping-agent/` and the code for the second lives under `merchant-agent/`.